**Q: Does the visual panel in MakeBox for Pinterest show up in any client, or is there a requirement?**

There is a requirement: the client has to support MCP Apps. When it does, the `pinterest-workspace` component of the MakeBox for Pinterest plugin for Claude opens the MakeBox for Pinterest panel beside the chat. In that panel you can create Pins with file upload, and you can review the queue, your boards, the journal and analytics. Check for MCP Apps support in the client you use, because opening the panel depends on it.